Which Devices Can Hide the Balances

Renée runs a small flower shop and moves between a desktop computer at the counter, an older Android tablet-sized phone she uses for deliveries, and her own iPhone. She uses Claude's Personal Finance feature, which is in beta, and wants to know which of her devices can keep balances out of customers' view.

Privacy mode, the Personal Finance setting that hides balances, works on the web, on desktop, on Android 13 or later, and on iPhone with the latest version of the app. Her counter computer is covered through either the browser or the desktop app. For the delivery phone, she needs to check that it runs Android 13 or a later version. On her iPhone, she should update the Claude app to its latest version before looking for privacy mode.